The connector endpoints of the Claude Admin API can list two things for an admin: the connectors of the organization and its connector requests. The listing includes who asked for each one. Anthropic announced these endpoints on December 9, 2026. They are in beta and available on Enterprise plans, with HIPAA organizations not included.